Precise pattern matching and an AI's understanding of code context are two different strengths, and AI-powered application security (AppSec) can draw on both. Anthropic's case study credits two things with making that combination possible at one cybersecurity company: a code analysis engine that is fast and deterministic, and a rule syntax that is friendly to large language models. Both belong to Semgrep, which built its AI-powered AppSec on that foundation.